The non-linear approach to teaching the AI Fluency Framework starts anywhere and moves flexibly between the competencies, which are Delegation, Description, Discernment and Diligence. It is one of four approaches in Claude Academy's course on teaching AI Fluency. More experienced students benefit from it because it reflects real-world complexity, whereas beginners who need structure are best served by the step-by-step linear approach.